**Q: I saw Semgrep listed among Anthropic's customers. What kind of company is it, and what does it do with Claude?**

Semgrep is a cybersecurity company. Anthropic's customer case study lists it as small in size and based in North America, and says it uses Claude in Amazon Bedrock to power many of the AI-assisted features it offers its customers. Those features help developers with three jobs: detecting code vulnerabilities, filtering them, and fixing them. A central aim is to minimize false positives, meaning alerts that flag something as a security problem when it is not one, because they waste engineering time. Claude is one of several large language models Semgrep uses, so it powers many of the AI features rather than being the company's only model.